**Questions and answers: model changes and the agent harness**

These answers draw on "Agent Harness Design: 3 Patterns for Harnessing Claude's Intelligence," an article published April 2, 2026. An agent harness is the loop, tools, context management and guardrails built around a model.

*Who wrote the article?*
Lance Martin, a member of technical staff on the Claude Platform team, wrote it.

*Should a harness switch models partway through a session?*
The article advises against it. The Claude API can cache prompts, but those caches are specific to a model, and a switch breaks them.

*What if part of the work calls for a cheaper model?*
The recommendation is to use a subagent, meaning a fork into a fresh context window that isolates work on a specific task, and to avoid changing the session's model.

*Can a harness feature stop being useful when a newer model arrives?*
It can, and Anthropic reported an instance from an agent that it built for long-horizon tasks. Sonnet 4.5 would wrap up prematurely when it sensed that the context limit was near. To address this "context anxiety," Anthropic added resets that cleared the context window. Opus 4.5 no longer showed the behavior, which left the context resets as dead weight in the harness.

*Where does the article send readers who want to apply its ideas?*
It points them to Anthropic's claude-api skill for using all the tools and patterns that it covers.